**Troubleshooting: a new component in a Claude Code plugin seems to be missing**

*Symptom:* you added a skill, subagent, theme or MCP server to a plugin called `my-plugin`, and you cannot find it in Claude Code.

*First check: has it been loaded?* A newly added component loads after you run `/reload-plugins` in the running session or start a fresh session. To check the component's file beforehand, run `claude plugin validate .` in your shell from the plugin directory.

*Second check: is the file in the right place, and are you using the right name?* Each component type has its own location and naming pattern.

- **Skill.** The `SKILL.md` file sits in its own directory under `skills/`. A `review` skill runs directly as `/my-plugin:review`. For automatic use, Claude compares the user's request with the skill's `description`, so confirm that the description covers what you asked for.
- **Subagent.** This is a separate assistant that Claude can delegate to. Frontmatter containing `name: security-reviewer` produces the full name `my-plugin:security-reviewer`, and you invoke it with `@agent-my-plugin:security-reviewer`.
- **Color theme.** A theme for the Claude Code interface is saved as `themes/<slug>.json`. Look in `/theme` for the value of its `name` field. A file containing `{"name": "Dracula", "base": "dark", "overrides": {"claude": "#bd93f9", "error": "#ff5555"}}` is listed as `Dracula`, marked as from `my-plugin`.
- **MCP server.** This component supplies Claude with tools from an external system, and its declaration belongs in `.mcp.json` at the plugin root. A server named `db` is listed in `/mcp` as `plugin:my-plugin:db`.